Header values on telemetry destinations, encryption key material, webhook signing secrets and vault credential secrets are never exposed by wildcard read permissions on Claude Platform on AWS. What surrounds them is visible: the organization's destinations, the ARNs and metadata of registered keys, and each webhook and vault. This split describes the `Get*` and `List*` wildcards, which are part of the AWS managed policies `AnthropicReadOnlyAccess`, `AnthropicInferenceAccess` and `AnthropicLimitedAccess`.